`brief`, `transform` and `reimagine`, later commands in the code-modernization plugin for Claude Code, all respect the verdicts a person gives in `modernize-review`. Business rules marked wrong or needing discussion count as not settled. `brief` lists them as open questions and never builds a Behavior Contract on them. `transform` and `reimagine` will not pin a wrong rule as the oracle (the reference for expected behavior), and they stop on a rule of Priority P0 that is still under discussion.